# Input that is sent again: four patterns on the Claude API

Some Claude API latency comes from text the model or the server has already seen. Four repeated-input patterns call for different levers.

**The same long prompt on every call.** Prompt caching reuses a prompt prefix up to a marked breakpoint, so it comes first, with static content at the top. After that, trim or defer whatever the task doesn't use. Anything dynamic above the breakpoint reads cold, meaning the cache doesn't help. On a short prompt the seconds gained can be too small to see, even where the cost saving is large.

**A cache that has gone cold.** If only the first request after a quiet spell is slow, three caching levers apply: pre-warming the cache ahead of the request, a longer cache duration, and keep-alives. All three are billed. An application with steady traffic, or with a short prefix, gains nothing from them.

**A conversation that keeps growing.** When a long history is uploaded again on every call, message threads are the lever, used on top of prompt caching. They don't suit one-call tasks, code that rewrites history, or a workload that needs context editing or compaction.

**A loop with many model calls.** Here the aim is fewer calls: prefetch what the application already knows, return more per call, move steps into code, or use programmatic tool calling. These interact with input size, because bigger pages of results add input tokens. A prefetch can also delay the first visible output.

None of these counts as a win until the project's eval shows that quality held and a measurement shows that the wait fell on that workload.